**Why can't I find `threads.get` or anything like it? I'm wiring up a thread browser for sessions on Claude Models on Google Cloud (Anthropic managed).**

No such permission exists, because session threads are governed by the session permissions in Google Cloud IAM. Listing threads, reading one thread, and reading its events or stream all need `sessions.get`:

```
GET /v1/sessions/{session_id}/threads
GET /v1/sessions/{session_id}/threads/{thread_id}
GET /v1/sessions/{session_id}/threads/{thread_id}/events
GET /v1/sessions/{session_id}/threads/{thread_id}/stream
```

All three predefined roles hold `sessions.get`, so `roles/claude.viewer` is enough for a read-only browser. An archive button changes the requirement: `POST /v1/sessions/{session_id}/threads/{thread_id}/archive` needs `sessions.archive`, which only `roles/claude.user` and `roles/claude.admin` include.